**I run operations at a small online brand and we use Fulfil. What everyday things could I ask Claude once the Fulfil connector is hooked up?**

With the Fulfil connector, Claude works from your Fulfil records to answer questions about inventory, orders and purchasing. Fulfil's listing in the Claude marketplace gives an example for each. On inventory: "How many units of SKU-1042 are on hand in each warehouse, and how many are already allocated?" On orders: "Why hasn't order SO-8891 shipped?" On purchasing: "Which purchase orders are past their expected delivery date?" So you can check stock per warehouse alongside what is already allocated, find out what is holding up a shipment, and spot late purchase orders.